**Where can a conversation go from its starting model?**

Look up the model that produced the existing thinking. A conversation begun on Claude Haiku 5.5, Claude Haiku 4.5, Claude Sonnet 5, Claude Opus 4.8 or an earlier Opus, Sonnet or Haiku model can move to either Claude Sonnet 5.5 or Claude Opus 5.5 with its reasoning retained. One begun on Claude Opus 5 keeps it with only one of the pair, and that same model also reads Claude Sonnet 5.5's blocks. On any platform that offers both models involved, this wider reader is Claude Opus 5.5.